A digital agency sets up a separate area of its Anthropic organization for every client project, adding teammates and pipeline identities by hand from a checklist. The operations lead would like those steps reviewed as code in the agency's Terraform repository.

Organization resources in the Anthropic Terraform provider (beta) cover this. Workspaces and their members are `anthropic_workspace` and `anthropic_workspace_member`. `anthropic_service_account` defines a service account, and `anthropic_workspace_service_account` adds one to a workspace. Workload Identity Federation has `anthropic_federation_issuer`, `anthropic_federation_rule` and `anthropic_federation_rule_workspace`. External keys use `anthropic_external_key`. The Terraform Registry lists further types.

On the Claude API these resources need an organization-level credential, such as an organization admin's login with the `org:admin` scope. Among the types named here, an Admin API key covers only workspaces, workspace members and external keys.